**Deep reasoning with a short reply**

Some tasks call for careful thought yet end in just a few words. Asking Claude in the prompt to be brief works against them: in a November 2026 Claude Cookbook test, requesting two lines cut thinking from 2,083 tokens to 296. On the Claude API, handle the answer's shape and the amount of thinking separately. Enforce the shape with structured outputs, a JSON schema passed in `output_config.format`, and set how much the model thinks with effort.